`retrieve`, `update` and `delete` on `client.beta().organization().claude_tag().bundles().credentials()` act on one credential of a Claude Tag bundle in the Anthropic Rust SDK (beta). All three use `/v1/organizations/claude_tag/bundles/{bundle_id}/credentials/{credential_id}`. `retrieve(CredentialRetrieveParams)` is a `GET` and `update(CredentialUpdateParams)` is a `POST`, and each returns `BetaClaudeTagBundleCredential`. `delete(CredentialDeleteParams)` is a `DELETE` and returns a different type, `BetaClaudeTagDeletedBundleCredential`.

```rust
// params is a CredentialDeleteParams
// awaiting returns BetaClaudeTagDeletedBundleCredential
client.beta().organization().claude_tag().bundles().credentials().delete(params).await
```